**The `bedrock-runtime` interface VPC endpoint for Claude apps gateway**

A `bedrock-runtime` interface VPC endpoint keeps the Amazon Bedrock traffic of Claude apps gateway off the public path. The gateway forwards model requests from developers' Claude Code sessions to an upstream, which is Bedrock in the worked AWS example on ECS Fargate. After creating the endpoint, point the `base_url` field of that upstream at it. This change covers Bedrock traffic only. The identity provider (IdP) that developers sign in through still needs internet egress.